**Giving a team the same instructions and files after leaving Claude for Government Web**

A team moving from Claude for Government Web to Claude Desktop may still want common instructions and common reference material. The way to get them is a skill for the instructions and a shared folder for the files, with the agency's data-sharing policies applied throughout. This pairing is needed because Claude Desktop connected to Claude for Government offers no shared projects, the feature that held both in the web app.